A colleague at another firm sent over a three-line recipe: open the Verification Portal, go to the Cyber Verification Program's page, and switch things on under **Access on linked accounts**. The recipient maintains a secure-coding assistant at an organization that also uses Enterprise Frontier Safeguards (EFS), and the colleague's firm doesn't. That difference matters. The recipe describes how an approved organization turns on the program's access levels for each linked AWS account or Google Cloud project, meaning an account it has proved to Anthropic it administers. With EFS in place, some platforms need different steps. Before changing any access level, read "Use the Cyber Verification Program with Enterprise Frontier Safeguards" and follow what it says for the platform in use. The Claude Help Center's "What to do after you're approved" covers what each platform needs.